**Single-record and batch calls in the HubSpot CRM API, compared**

The HubSpot CRM API offers most object operations in two forms: one record per request, or a batch of inputs per request. The table uses the notation of the hubspot-api skill's endpoint reference in Anthropic's claude-tag-plugins repository, where `?` marks an optional field. Batch paths are POSTs under `/crm/v3/objects/{type}/batch/`.

| Task | Single record | Batch endpoint and body |
|---|---|---|
| Read | `GET /crm/v3/objects/{type}/{id}` | `read`: `{inputs:[{id}], properties, propertiesWithHistory?, idProperty?}` |
| Create | `POST /crm/v3/objects/{type}` with `{properties, associations?}` | `create`: `{inputs:[{properties, associations?}]}` |
| Update | `PATCH /crm/v3/objects/{type}/{id}` with `{properties}` | `update`: `{inputs:[{id, properties, idProperty?}]}` |

Options travel differently in the two forms. The single read takes `properties`, `propertiesWithHistory`, `associations`, `archived` and `idProperty` as params, and the single update takes `idProperty` as a param. The batch calls carry their options in the body.

Two more batch endpoints complete the set of five. `upsert` creates or updates records keyed on a unique property, using `{inputs:[{idProperty, id, properties}]}`, and `archive` takes `{inputs:[{id}]}`.

All five batch endpoints stop at 100 inputs per call. Outcomes are reported per input, which means the caller has to read the response's `status` and `errors`.

Listing is a separate case, because it needs no record IDs. `GET /crm/v3/objects/{type}` has a `limit` of up to 100 and also accepts `after`, `archived`, `propertiesWithHistory`, a comma-separated `properties` list and a comma-separated `associations` list of object types.